A restaurant purchasing tool needs more than the total from each supplier bill. It has to track every product, quantity and price, and a bill may list one item or forty. The developer's first idea is flat fields named item1, item2 and so on, which breaks as soon as a bill runs long.

Structured outputs on Claude Platform make Claude's response follow a JSON schema, and in the Python SDK that schema can be a Pydantic model containing other models. Define the repeating row as its own class and reference a list of it:

```python
from pydantic import BaseModel


class LineItem(BaseModel):
    description: str
    quantity: float
    unit_price: float


class Invoice(BaseModel):
    invoice_number: str
    date: str
    total_amount: float
    line_items: list[LineItem]
    customer_name: str
```

Passing `output_format=Invoice` to `client.messages.parse` asks for the header values and the rows together in one request, with each row held in `line_items`.